**Q: Which routes does the Canopy spec give me for managing projects?**

The endpoint map in the Canopy build plan (`shared/src/endpoints.ts`, specified in the archived `anthropics/riv2025-long-horizon-coding-agent-demo` repository) defines five project endpoints. `createProject` is a POST to `/projects`. `listProjects` is a GET to `/projects` that takes `PaginationSchema` as its query and returns an array of `ProjectSchema`. The other three share the path `/projects/:id`: `getProject` uses GET, `updateProject` uses PUT with an `UpdateProjectSchema` body, and `deleteProject` uses DELETE. The list entry reads:

```typescript
listProjects:   { method: 'GET',    path: '/projects',              query: PaginationSchema,    response: z.array(ProjectSchema) },
```